Pausing the bootstrap fetch in Claude Desktop on 3P does not require deleting the saved bootstrap config URL. By default the app retrieves and applies settings from that URL at launch, because the switch controlling this defaults to `true`. Setting the switch to `false`, in an MDM profile or the local configuration file, leaves the URL stored while the fetch is skipped. The switch is the boolean key `bootstrapEnabled`, which has existed since version 1.10628.0.